**Can existing customers get long-lived access without starting over?**

*Our customers' access tokens expire within an hour, and we have no way to renew them. They linked months ago. Is it too late?*

It isn't. A refresh token gets new access tokens without asking the customer again, and a customer already linked through Linked billing (beta on the Claude API) can still grant one:

1. In the Claude Console, turn on **Offline access** on the app's **Permissions** tab.
2. Have the customer approve again, with their existing user profile and no unlinking, asking for these scopes:

```
billing:attribution offline_access
```

3. Take the new connection ID from the code exchange and overwrite the one you stored.

Make sure that your back end handles step 3 as an update to the existing record.